To pay less for the Claude API while keeping output quality unchanged, a project can cache its prompts, clean up the tokens it sends in (auditing the prompts as part of that), tidy the structure of its loops, clean up the tokens the model writes out, and process work in batches. These measures are prompt caching, input-token hygiene, loop hygiene, output-token hygiene and batch processing, known collectively as the free wins.